A reply in 5-20 seconds is what live chat users get for common questions, a speed that Anthropic's customer story calls critical for e-commerce engagement. Email brings more complex issues that need specific actions, and there Claude's reasoning does the work; Tidio CTO Marcin Gwizdała credited function calling in Claude models, versions unnamed, with helping to understand constraints and make plans. Both channels are handled by Lyro, the AI agent from Tidio.